A care coordinator sees that her browser helper and linked work tools are working again and assumes that anything an administrator switched on is safe for patient details.

That assumption is wrong under the unified HIPAA configuration on Claude Enterprise plans. Some features are available but aren't covered by the Business Associate Agreement (BAA), so protected health information (PHI) must stay out of them even after an Owner turns them on:

- Connectors and MCP servers, including the GitHub integration, and Ask your org
- Plugins, desktop extensions, and Claude in Chrome
- Network access from code execution or cloud sessions, and external websites
- New artifacts, Claude for Microsoft 365, Claude Design, and Claude Science
- Computer access
- Any other beta or research preview feature that isn't marked as covered

She should process PHI only with covered features, such as chat under a BAA accepted after December 2, 2025.